A property-management startup clones its maintenance agent for every building it signs, purely so that boiler quirks from Elm Street don't turn up in answers about Harbor Court. Forty near-identical copies now need updating whenever the prompt changes.

One agent config is enough in Claude Managed Agents. Memory is kept apart by giving each building its own memory store (public beta), a collection of text documents that persists across sessions. The same pattern works per end-user, per team or per project. The store is chosen in `resources[]` at session creation. In Python:

```python
store = client.beta.memory_stores.create(
    name="Harbor Court",
    description="Maintenance history for one building.",
)
session = client.beta.sessions.create(
    agent=agent.id,
    environment_id=environment.id,
    resources=[{"type": "memory_store", "memory_store_id": store.id}],
)
```

Save each building's `memstore_...` ID and reuse it for later sessions. The building must be known beforehand, because stores attach only when the session is created.